**Stopping point for effort cuts on Claude?**

Inside the noise band. The noise band is the range over which your eval's results vary from run to run, and in an eval-driven cost-reduction search for a Claude app, effort cuts stop inside it. Pushing further pays poorly, because each step down in effort saves less than the previous one while variance grows. To tell where you stand relative to the band, compare aggregate results over multiple runs and require non-inferiority, meaning the lower effort scores no worse overall. Single cases can't tell you, since failures at lowered effort move between runs rather than staying on fixed cases.